A bike shop owner has only ever posted on the shop's social accounts and wonders what other ways exist to reach riders, and how to think about them as a set. The campaign-plan skill in Anthropic's Marketing plugin sorts marketing channels into three types and tells Claude to consider channels from them when writing the brief's Channel Strategy section.

Owned channels are the blog, email, website, and social media profiles. Earned channels are PR, influencer partnerships, guest posts, and community engagement. Paid channels are search ads, social ads, display, sponsored content, and events.

Under this grouping, the shop's social profiles count as owned, while social ads count as paid. A guest post on a cycling site would be earned. The skill tells Claude to recommend channels based on the audience and the goal, so the mix depends on what the owner enters for those.